**Turning on the Compliance API with AWS credentials**

An organization that works through Claude Platform on AWS can turn on the Compliance API with a SigV4-signed request. The access key ID and secret key go to `--user`, the session token goes in `x-amz-security-token`, and the workspace ID goes in `anthropic-workspace-id`:

```bash
curl https://aws-external-anthropic.$AWS_REGION.api.aws/v1/organizations/compliance_settings \
    -H 'Content-Type: application/json' \
    -H 'anthropic-version: 2026-10-21' \
    --aws-sigv4 "aws:amz:$AWS_REGION:aws-external-anthropic" \
    --user "$AWS_ACCESS_KEY_ID:$AWS_SECRET_ACCESS_KEY" \
    -H "x-amz-security-token: $AWS_SESSION_TOKEN" \
    -H "anthropic-workspace-id: $ANTHROPIC_AWS_WORKSPACE_ID" \
    -d '{"state": {"type": "enabled"}}'
```

The path `/v1/organizations/compliance_settings` in that command belongs to the Update Compliance Settings endpoint.